**Keeping AWS files somewhere other than `~/.aws`**

With no bearer token configured, Claude Desktop on 3P, the app's third-party inference deployment, looks in `~/.aws` for the AWS config and credentials it uses with Amazon Bedrock. An administrator who stores them elsewhere should give them a folder of their own, use regular files instead of links, and put any `credential_process` program out of the user's write access. The folder is then entered as a string in the **AWS config directory** setting, the key `inferenceBedrockAwsDir`, which dates from version 1.2581.0.